**I edited `.env` with the gateway address, yet Compose seems to use the values from my terminal profile. What gives?**

Your shell's values override the ones in `.env`. When a self-hosted Claude Managed Agents server on Docker Compose reaches a model gateway through `ANTHROPIC_BASE_URL`, `ANTHROPIC_API_KEY`, or `ANTHROPIC_AUTH_TOKEN`, those variables belong in `.env` and not in the shell. To keep exported copies out of the way, put an `env -u` prefix for all three in front of every `docker compose` command:

```bash
env -u ANTHROPIC_BASE_URL -u ANTHROPIC_API_KEY -u ANTHROPIC_AUTH_TOKEN docker compose up -d
```

The example uses `up -d` for a reason. A plain restart doesn't reread `.env`, so run `docker compose up -d` after you change that file.